The Access Transparency feed is the stream of `anthropic_access` and `cmek_preserve` activities that Claude Platform delivers through the Compliance API. The first type records an Anthropic employee viewing covered content, and the second records content being preserved past standard retention. Anthropic delivers both types within 2 business days of the action they describe. An entry's `accessed_at` value may therefore sit as much as 2 business days before the moment the entry can be read. Anthropic warns against treating this feed as a channel for real-time alerts.